**Q: I thought `max_tokens` limited only the visible answer. And then one of my Claude API responses reported more output tokens than I allowed. What does it really cap?**

`max_tokens` covers thinking and text together, so the tokens Claude spends reasoning come out of the same allowance as the answer. Claude doesn't write past that limit.

Two details matter for tool use. In a tool loop, each request has its own limit, so `max_tokens` doesn't cap the loop as a whole. Also, a single request that uses server tools can call the model more than once. In that case the response's `usage.output_tokens` can be higher than the `max_tokens` you sent. If your request included server tools, that can explain the number you saw.